**How to Display Other Participants' Video with the Zoom Video SDK for Web**

These steps follow the Video SDK web troubleshooting guide in the partner-built Zoom plugin for Claude (anthropics/knowledge-work-plugins). They assume that `client` has joined a session and that `stream` is the result of `client.getMediaStream()`.

**Step 1: Attach a video and place it on the page.** The call to `stream.attachVideo()` is awaited and gives back a video element. Adding that element to the page is the app's job.

```javascript
const videoElement = await stream.attachVideo(userId, VideoQuality.Video_360P);
container.appendChild(videoElement);
```

**Step 2: React when a participant's video changes state.** Register a handler for `peer-video-state-change`. An action of `'Start'` means attach and append, and any other action means detach.

```javascript
client.on('peer-video-state-change', async (payload) => {
  if (payload.action === 'Start') {
    const element = await stream.attachVideo(payload.userId, VideoQuality.Video_360P);
    container.appendChild(element);
  } else {
    await stream.detachVideo(payload.userId);
  }
});
```

**Step 3: Render the people who were already there.** A user who joins mid-session may see only their own video, because existing participants' videos do not render automatically. The guide's fix pauses for 500 ms after joining and then walks the list from `client.getAllUser()`. It attaches and appends video for each user whose `bVideoOn` is true, skipping the current user by comparing against `client.getCurrentUserInfo().userId`.

```javascript
async function renderExistingParticipants() {
  await new Promise(resolve => setTimeout(resolve, 500));
  
  const users = client.getAllUser();
  const currentUserId = client.getCurrentUserInfo().userId;
  
  for (const user of users) {
    if (user.bVideoOn && user.userId !== currentUserId) {
      const element = await stream.attachVideo(user.userId, VideoQuality.Video_360P);
      document.getElementById(`video-${user.userId}`).appendChild(element);
    }
  }
}
```